Nested objects and messages built from a stream are the wrong places to read a request ID in the Anthropic Python SDK: accessing `_request_id` on either raises `AttributeError`. The right place depends on how the request was made. After a regular `client.messages.create()` call, use the top-level object:

```python
from anthropic import Anthropic

client = Anthropic()

message = client.messages.create(
    max_tokens=1024,
    messages=[{"role": "user", "content": "Hello, Claude"}],
    model="claude-opus-5-6",
)
print(message._request_id)
```

With the streaming helper, inside `with client.messages.stream(...) as stream`, the ID comes from `stream.request_id`.